"Summarize this report and draft a response" is the kind of request that suits a chat interface, where drafting, research and analysis happen conversationally. Anthropic's Claude product matrix, the when-to-use-what table in the Claude Cowork product guide, assigns that example to a surface meant for anyone and available in three places: browser, desktop and mobile. The matrix calls this surface Chat.